# Decision Guide: Picking a Code Execution Tool Version in the Beta Claude Messages API

The code execution tool in the beta Claude Messages API is declared with one of four `type` values. Whichever one you pick, `name` stays `"code_execution"`, which is how the model calls the tool and how `tool_use` blocks label it.

| `type` | REPL state persistence | Permitted in `allowed_callers` |
|---|---|---|
| `code_execution_20250522` | not described for this version | no |
| `code_execution_20250825` | no (the next version adds it) | yes |
| `code_execution_20260120` | yes | yes |
| `code_execution_20260521` | yes | yes |

**Must Python variables survive from one request to the next?** Choose `code_execution_20260120` or `code_execution_20260521`. The first of these takes `code_execution_20250825` and adds REPL state persistence, meaning that Python interpreter state such as variable bindings is kept across requests. The second is likewise a code execution tool with that persistence. Two conditions apply: the feature works with programmatic tool calling, and the later requests have to reuse the container.

**Will the version be listed as a caller on a tool definition?** The bash and code execution definitions have an optional array, `allowed_callers`, with four permitted values: `"direct"`, `"code_execution_20250825"`, `"code_execution_20260120"` and `"code_execution_20260521"`. The oldest version, `code_execution_20250522`, works as a tool `type` but cannot be written in that array.

A pairing that answers yes to both questions:

```json
[
  {"type": "code_execution_20260120", "name": "code_execution"},
  {
    "type": "bash_20250124",
    "name": "bash",
    "allowed_callers": ["direct", "code_execution_20260120"]
  }
]
```